Lena runs a support console where a person may send several messages to a running agent. While a reply streams in, she wants to know which of those messages it is answering. Her prototype is in Python, and she can't find any such identifier on the streamed objects.

The field she has in mind is `user_message_uuid`, part of Claude Agent SDK streaming with partial messages enabled. Under certain conditions, Claude Code sets it on the turn's first stream event that isn't a ping, and sets it again when the message the turn is answering changes. It is not placed on every event, and since it depends on conditions, code shouldn't count on it always being there.

The catch for Lena is the language: the Python `StreamEvent` doesn't expose `user_message_uuid`, which is why her search came up empty. In TypeScript, the stream event wrapper is `SDKPartialAssistantMessage`.